**Design note: preflight gates for a Claude Tag offboarding tool**

An internal tool that removes Slack channels from Claude Tag needs gates in front of its one destructive call, because a removal can't be undone. The tool uses the Claude Tag API, a beta for Claude Enterprise organizations only, through the Python SDK, with the Enterprise Admin API key in `ANTHROPIC_API_KEY`.

**Gate 1: Claude is off.** The API usually refuses a removal while Claude is on, which protects channels in use. The tool looks up the channel's `slch_` ID and sets `enabled` to `false`. Under a restricted compliance configuration, such as zero data retention, the setting can't be changed, so the tool only finds the ID. Removal then works even with Claude on.

**Gate 2: the inherited value.** When Claude must stay off, the tool calls List Slack Workspaces with `include_inherited` set to `true`. A workspace whose `enabled` is `true` stops the run, since removal would turn Claude back on. For a channel shared across an Enterprise Grid this lookup isn't sufficient, so the operator keeps that channel and limits Claude in it.

**Gate 3: a person has looked.** The operator confirms a review of the channel in claude.ai. Removal also deletes configuration that the API doesn't show, such as the channel's plugin list, so code alone can't perform this review.

**Gate 4: exports are finished.** Transcripts that must be kept are exported first. They name the channel by its agent ID.

Only after the gates pass does the tool run the delete:

```python
import anthropic

client = anthropic.Anthropic()

deleted = client.beta.organization.claude_tag.slack_channels.delete(
    "slch_011CZkZmRt4vNq8sHbYw2KdX"
)

print(deleted.slack_channel_id)
```

If the request returns `400`, the tool directs the operator to the channel removal rules, which are part of the Claude Tag channel and workspace rules.